**Questions and answers on turning the router into the single loop**

These answers describe the single loop plan in the "as-tool" run of the support-desk example in anthropics/single-agent-loop-kit, based on an audit dated 2026-10-09.

**Which agent becomes the single loop?**
The router, whose verdict is `main` at high confidence. Every request already passes through it, and it already writes the final reply to the customer.

**What coordination machinery disappears as subagents fold into it?**
The plan calls this machinery glue: routers, classifiers, planners and context passing. Its list covers the `delegate` tool along with its agent enum and dispatch, the brief written for each specialist and the stitching of their summaries, and ordering rules whose only purpose is passing context between agents. Per-agent tool ownership is listed too; at the time of the audit three agents each wrapped `get_order`. The `run_subagent` function has a condition attached: it goes once nothing but diagnostics calls it.

**What does the fold step take from the existing prompts?**
The plan's prompt notes gather four kinds of material from each prompt: hard limits that belong in tools, persona to drop, instructions about other agents, and router rules that conflict.

**How does an interrupted effort resume?**
A status checklist tracks two milestones. The end of step 0 is verdicts agreed with the person, and the end of step 1 is the main eval agreed and the baseline measured. A fresh session starts from the first unticked box there, then moves to the first unticked worklist item. In this run both boxes are ticked, with `evals/golden.jsonl` agreed as the main eval.